The function `handle_bash_block` receives a tool-use block for the `bash_20250124` tool in Anthropic's Python orchestration mode example for the Claude API (`claude-opus-5-6`) and inspects two inputs, `restart` and `command`. It checks `restart` first and, when the value is `True`, answers "Shell restarted." with no error. A missing, empty or non-string `command` returns an error. Anything else goes to `run_bash`, which executes locally without a sandbox.

```python
def handle_bash_block(block) -> tuple[str, bool]:
    if block.input.get("restart") is True:
        return "Shell restarted.", False
    command = block.input.get("command")
    if not isinstance(command, str) or not command:
        return "bash error: no command was provided.", True
    return run_bash(command)
```